**Reacting when a Zoom webinar poll opens or closes**

To show a poll when it begins and to notice when it finishes, a web app embedding a Zoom webinar listens for events on its Meeting SDK client. The opening event delivers the poll itself as `payload.poll`, so the handler has something to display. According to the Zoom plugin's Meeting SDK webinars reference in anthropics/knowledge-work-plugins, the opening event is named `poll-started` and the closing one `poll-ended`, and each is registered through `client.on(...)`.

```javascript
client.on('poll-started', (payload) => {
  displayPoll(payload.poll);
});

client.on('poll-ended', (payload) => {
  console.log('Poll ended');
});
```